**Code review: a launch script for Claude Code telemetry over gRPC**

The script sends Claude Code (v2.1.326 or later) OpenTelemetry metrics to the team's own collector, which requires mutual TLS (mTLS) and uses a private certificate authority (CA). The author wants host attributes and fewer per-session and per-account labels.

```bash
export CLAUDE_CODE_ENABLE_TELEMETRY=1
export OTEL_METRICS_EXPORTER=otlp,console
export OTEL_EXPORTER_OTLP_PROTOCOL=grpc
export OTEL_EXPORTER_OTLP_METRICS_ENDPOINT=10.0.0.1:4317
export CLAUDE_CODE_CLIENT_CERT="$CERT"
export CLAUDE_CODE_CLIENT_KEY="$KEY"
export OTEL_RESOURCE_INCLUDE_HOST=1
claude
```

**Certificate variables.** These two belong to `http/protobuf` and `http/json`. The protocol in effect for a signal, from `OTEL_EXPORTER_OTLP_PROTOCOL` or its per-signal override, decides the set for metrics, logs, and traces (beta) alike. With `grpc`, use `OTEL_EXPORTER_OTLP_CLIENT_CERTIFICATE` and `OTEL_EXPORTER_OTLP_CLIENT_KEY`, and trust the CA through `OTEL_EXPORTER_OTLP_CERTIFICATE`. Variants such as `OTEL_EXPORTER_OTLP_METRICS_CLIENT_KEY` allow a separate certificate per signal. Claude Code would ignore all of these if the session exported to the Enterprise Admin Console's collector.

**Exporter list.** `console` in the metrics, logs, or traces exporter variable makes `host.name` and `host.id` go missing. Delete it.

**Endpoint.** A per-signal endpoint that isn't a URL also loses those attributes. Add a scheme; the revision uses `https://` for this TLS collector.

**Cardinality.** `session.id`, cloud sessions' `ccr.session.id`, `user.account_uuid`, and `user.account_id` are included by default in metrics and events. Two switches remove them.

```bash
export CLAUDE_CODE_ENABLE_TELEMETRY=1
export OTEL_METRICS_EXPORTER=otlp
export OTEL_EXPORTER_OTLP_PROTOCOL=grpc
export OTEL_EXPORTER_OTLP_METRICS_ENDPOINT=https://10.0.0.1:4317
export OTEL_EXPORTER_OTLP_CLIENT_CERTIFICATE="$CERT"
export OTEL_EXPORTER_OTLP_CLIENT_KEY="$KEY"
export OTEL_EXPORTER_OTLP_CERTIFICATE="$CA"
export OTEL_RESOURCE_INCLUDE_HOST=1
export OTEL_METRICS_INCLUDE_SESSION_ID=false
export OTEL_METRICS_INCLUDE_ACCOUNT_UUID=false
claude
```